Moving token requests for a farm equipment dealer's parts-lookup agent onto a private path is nearly finished. The login server has a proxy route and updated metadata, but the parts server still tells clients to use the old, IP-restricted login address.

When OAuth is routed through MCP tunnels on Claude Platform (research preview), the MCP server has to point at the tunnel issuer too. It does so in its `/.well-known/oauth-protected-resource` response:

```json
{
  "resource": "https://mcp.<tunnel-domain>",
  "authorization_servers": ["https://auth.<tunnel-domain>"]
}
```

Here `resource` holds the tunnel address of the MCP server, and `authorization_servers` names the tunnel hostname of the authorization server. Replace `<tunnel-domain>` with the domain assigned to the tunnel. In the completed configuration, Anthropic's back end fetches discovery documents, `/token` and `/register` through the tunnel, and browsers keep requesting `/authorize` on the existing hostname.